**Q: If leftover blood or tissue ends up helping a company, the participant gets no money and usually never sees the results. Is that how the clinical-trial-protocol skill describes it?**

Yes. The Section 10.4 guidance in Anthropic's clinical-trial-protocol skill (anthropics/healthcare repository) says that stored biospecimens, meaning blood, tissue and other samples, may be shared with academic or commercial researchers. Commercial use is possible, with no financial benefit to the participant. Results of future research are not returned to participants unless they are clinically actionable and the institutional review board (IRB) has approved their return.

The guidance also says specimens are coded or deidentified. The future research is unspecified at this time and may include genetic or genomic research, biomarker discovery or other exploratory work.